What should go in the `content` of a computer use result depends on the action that was performed. After a click or typed text under `computer_toolset_20260801` in the Claude API, `[{ "type": "text", "text": "OK" }]` does the job. A request for the pointer's location, made through `cursor_position`, is answered with the coordinates written as text. Just two actions call for a picture, for instance an `image` block whose `source` is base64 with `media_type` `image/png`, and those two are `screenshot` and `zoom`.